# Decision guide: choosing a thinking `display` value on Claude Opus 5.6

Responses from Claude Opus 5.6 (`claude-opus-5-6`) on the Messages API can contain `thinking` blocks, and the `display` field of the `thinking` parameter decides what those blocks hold. Two kinds of content are involved: the model's reasoning, and its progress updates, which are any text between tool calls longer than a sentence or two. Shorter text between tool calls remains in `text` blocks.

| What users should see | Setting | What comes back |
|---|---|---|
| Neither kind | Leave the default | Empty `thinking` blocks |
| Progress only | `"updates"` (beta) | A summary of each progress update, with reasoning hidden |
| Progress and reasoning | `"summarized"` | Summaries of both, mixed together |

**Keep the default** when the application needs only the `text` blocks.

**Choose `"updates"`** for an agent interface that reports what is happening during a long tool loop without showing reasoning. Send the `thinking-display-updates-2026-08-18` beta header, which this value requires.

**Choose `"summarized"`** when reasoning belongs on screen as well. In Python:

```python
thinking = {
    "type": "adaptive",
    "display": "summarized",
}
```

With either summary setting, walk through the response in order and render every `text` block and every `thinking` block that isn't empty. The summaries are not the model's original wording, so use them for display and nothing else. Prompting Claude Opus 5.6 for progress updates is another available option.

Staying with the default doesn't make thinking free. Claude Opus 5.6 bills thinking tokens as output tokens and counts them toward `max_tokens` even when no thinking text is returned. The way to spend fewer is a lower effort level in `output_config`.